Two pre-release capabilities are on the roadmap for a museum's visitor-guide chatbot, and the developer can't tell where their names go. One draft puts them in the URL, and another puts them in the JSON body.

On the Claude API, a beta feature is switched on by an HTTP header. Put the beta's name in the request's `anthropic-beta` header. When one request uses several beta features, list the names in that header with commas between them.

Suppose the guide uses the MCP connector, which reaches remote Model Context Protocol (MCP) servers from the Messages API, and also adds servers partway through a conversation. Its header reads:

```http
anthropic-beta: mcp-client-2026-09-15,inline-tools-2026-09-15
```

Names for different features can share the list, but include only one name that starts with `mcp-client`, and pick one that your platform accepts.